**Syncing a counter or toggle without a server**

When the state that Zoom meeting participants share is as simple as a counter or a toggle, a Zoom App can keep it in sync with no server at all. The app relies on `connect()` plus `postMessage()` from the Zoom Apps SDK. The Collaborative Apps guide in the Zoom plugin for Claude, in Anthropic's knowledge-work-plugins repository, calls this pattern SDK messaging and presents it as the simplest of its synchronization options, at low complexity.